`description`, a field in the YAML frontmatter of an Agent Skill's `SKILL.md`, should cover two things: what the Skill does and when to use it. Three hard limits apply to the value. It must be non-empty, it has a maximum of 1,024 characters, and it cannot contain XML tags. The field is part of the metadata that is pre-loaded at startup, along with the Skill's `name`.